**Order of operations for moving an MCP tunnel (Claude Enterprise) onto a setup-added CA?**

Three steps, in this sequence, for an install whose stored certificate authority (CA) was lost:

1. **Serve the new certificate.** First confirm with OpenSSL 3 that the stored CA signed the stored server certificate, and continue only on `OK`.
2. **Check the new CA.** Print the install's CA fingerprint, have an Owner compare it with the CA that setup added, and then test the tunnel with a tool call.
3. **Revoke the old CA and the setup token.** This happens only after the test passes.

Revocation is last because requests fail immediately on any install that still uses a revoked CA. If the OpenSSL check or the fingerprint comparison fails, revoke nothing. Research preview tunnels need release 3.0.0 or later.